# Worked example: from `binance_exchange` to a Tres Finance account

This example follows one exchange through the tres-wallets-upload skill of the TRES Finance plugin for Claude Code. The user wants to connect the exchange whose `id` is `binance_exchange`, under the account name "My Binance Account".

**Asking Tres what the exchange needs.** The lowercase `id` serves as `exchangeName` in a GraphQL query to the TRES MCP:

```graphql
query ExchangeRequiredFields {
  exchangeRequiredFields {
    requiredFields(exchangeName: "binance_exchange") {
      name
      type
      description
      mapping
    }
  }
}
```

**Reading the result.** Every returned field has four properties. `name` is the credential field key, and `description` is the human-readable label shown to the user. `type` determines the input type. `mapping` is the key used when `platformKeys` is constructed, for example `platform_keys.api_key`.

**Building the account.** Once the values are collected and the user has confirmed, the account is sent to the `updateBatchInternalAccounts` mutation. Following the skill's template, the variables look like this:

```json
{
  "name": "My Binance Account",
  "identifier": "My Binance Account",
  "parentPlatform": "BINANCE_EXCHANGE",
  "tags": ["<tag1>"],
  "enforceCollectTransactions": true,
  "platformKeys": "{\"api_key\": \"...\", \"api_secret\": \"...\"}"
}
```

Three details matter. The account name fills both `name` and `identifier`, since an exchange has no blockchain address. The `id` that was lowercase in the query is uppercased for `parentPlatform`. Finally, `platformKeys` is a JSON string and not an object, which explains the escaped quotation marks. It is assembled from the pairs of `field.mapping` and value that were collected from the user.